Seeing `was sent after the call ended` in a Claude Messages API response means that one async tool call has a result too many. The call was first answered with `status: "running"`, later received its final result, and then got another `tool_result`. The API rejects such a request with a 400 `invalid_request_error` before it calls Claude. Drop the result that came after the final one; Claude won't receive that output.